**Q: How do I give Claude access to GitHub without coding every operation?**

Connect your server to a GitHub MCP Server. MCP is the Model Context Protocol, and an MCP Server is a wrapper around an outside service that comes with tools already implemented. In a GitHub MCP Server, a tool such as `get_repos` already has its schema and its function, and that function calls GitHub. Your server communicates with Claude and with the MCP Server, and Claude can use the pre-built tools. The result is access to that GitHub functionality without writing the integration code yourself.